**Esc saves Claude Code settings instead of undoing them**

Someone who presses Esc expecting to throw away settings edits in Claude Code is relying on older behavior. On June 19, 2026, release 2.1.183 made Esc save and close rather than revert. The same release let both the Space key and the Enter key alter whichever setting is selected. These keys apply to the toggles in `/config`.